# Decision guide: proceed, retry, or ask Anthropic?

Setting up a Google Cloud Storage bucket as customer-owned storage for Enterprise Frontier Safeguards (beta) has several points where you must choose whether to continue. The setup registers the bucket with the Admin API, then applies a Terraform file called `customer-bucket-setup-gcs.tf`.

**Did registration fail over your organization's access?** Read `error.details.error_code`. With `provider_not_allowed`, the Google Cloud Storage option isn't available to your organization, so contact your Anthropic account team. With `grant_required`, Anthropic's approval for customer-owned storage is missing. With `organization_not_eligible`, the feature isn't offered to you, and the `message` explains why or points you to the account team.

**Are you ready to run Terraform?** Only after signing in with both `gcloud auth login` and `gcloud auth application-default login`, and enabling `storage.googleapis.com`, `cloudkms.googleapis.com`, and `iam.googleapis.com`, each like this:

```bash
gcloud services enable iam.googleapis.com --project acme-claude-storage
```

Next come `terraform init` and `terraform apply`, the latter with five `-var` values: `project_id`, `project_number`, `organization_id`, `bucket_name`, and `region`.

**Should you approve the first plan?** Answer `yes` if it reads `Plan: 42 to add, 0 to change, 0 to destroy.` If not, answer `no`, overwrite the file with a fresh download, and run the two `terraform` commands once more. Contact the account team if the mismatch persists.

**Can you test right after the apply?** Hold off for 10 minutes while the grants take effect. Then click **Test setup** in the Claude Console and wait for **Ready**, or activate the bucket through the Admin API.

**Can you clean up afterward?** Keep the whole folder and the apply command. The Console won't display the command again after a passing test or an activation.